Rashid manages integrations for an inventory product that already has an app in the Okta Integration Network. A retail customer trying to connect its staff to the product from Claude automatically complains that it has to build an extra Okta app by hand.

The customer is setting up Enterprise Managed Auth, the Claude Team and Enterprise feature that connects users to an MCP connector without sending each one through an OAuth consent screen. In one form of it, the customer's identity provider issues and signs the identity assertion, the JWT that Claude presents to the product's authorization server.

The fix is on Rashid's side. A product with an Okta Integration Network app should work with Okta to enable Cross App Access (XAA) for that app. Without XAA, customers need to create a custom Okta app for the product.